**I added the web search tool halfway through a conversation and the Claude API returned a 400. I expected a cache miss at worst. What happened?**

If you're using a model with preserved thinking, the edit probably invalidated thinking blocks in your history. On those models, editing the tools, the system prompt, or an earlier message invalidates the thinking blocks that come after the edit. A request that sends those blocks back can get a 400 error. Adding the web search tool counts as such an edit, and so does modifying a tool definition.

To avoid the error, change tools or instructions by appending a message to the conversation, leaving the existing tools, system prompt and earlier messages unedited.